Seven placeholders left behind by a 15-minute interview, skipped because the questions didn't apply to the user, are worth less than the right fields completed in a well-scoped 3 minutes. That comparison is the stated justification for hard branching, the practice of pruning setup questions according to the IP subject areas a user selects. It is the argument made by the cold-start-interview skill, which writes the practice profile for the ip-legal plugin in Anthropic's claude-for-legal repository on GitHub.